Priya manages certificates at a logistics company. A colleague is building a VM that Claude Code sessions on the company's own runners will use to reach outside hosts, and he asks her to sign its certificates with the corporate intermediate, as she does for internal web servers.

That VM will run Claude Code's self-hosted Agent Proxy, which is in public beta, and Priya should turn the request down. The proxy needs two certificate authorities (CAs): an interception CA and a serving CA. Both must be new CAs that only the proxy uses, so neither the corporate root nor a corporate intermediate is suitable. The serving CA signs the certificate of the listener that runners connect to. Instead of reusing the company chain, her colleague creates the pair on the proxy's VM and later makes the runners trust both CAs.